**Scope lists in the example `ROLES` object**

The example `ROLES` object in the Zoom plugin's authorization-patterns reference assigns scopes to four roles for a developer's own backend. The `admin` role holds read and write admin scopes for user, meeting, recording and account. `manager` gets four admin scopes, `user` gets four user-level scopes, and `viewer` gets two.

```javascript
const ROLES = {
  admin: {
    scopes: [
      'user:read:admin', 'user:write:admin',
      'meeting:read:admin', 'meeting:write:admin',
      'recording:read:admin', 'recording:write:admin',
      'account:read:admin', 'account:write:admin'
    ],
    description: 'Full administrative access'
  },
  
  manager: {
    scopes: [
      'user:read:admin',
      'meeting:read:admin', 'meeting:write:admin',
      'recording:read:admin'
    ],
    description: 'Manage meetings and view users'
  },
  
  user: {
    scopes: [
      'user:read',
      'meeting:read', 'meeting:write',
      'recording:read'
    ],
    description: 'Manage own meetings and recordings'
  },
  
  viewer: {
    scopes: [
      'meeting:read',
      'recording:read'
    ],
    description: 'View-only access'
  }
};
```